**An approved list and a banned list on the same tool**

A homework helper's developer wants its agent to search approved reference sites and avoid a forum, so she fills in both lists on one tool. Claude Managed Agents (beta header `managed-agents-2026-04-01`) answers with a 400 `invalid_request_error` that includes:

`Only one of allowed_domains or blocked_domains may be set.`

A `web_search` or `web_fetch` entry in the agent toolset's `configs` may carry `allowed_domains` (the only reachable hosts) or `blocked_domains` (unreachable hosts), never both. Here the allow list suffices, because it does not cover the forum. The limit is per entry, so the two tools can differ, as in this Python value:

```python
"configs": [
    {"name": "web_search", "allowed_domains": ["arxiv.org"]},
    {"name": "web_fetch", "blocked_domains": ["ads.example.com"]},
]
```